**The Claude directory portal flipped my plugin to Needs changes. Does that mean it was rejected, and how do I find out what's wrong?**

For a plugin bundle in the Claude directory developer portal, **Needs changes** covers two situations. Either the newest version of the plugin didn't pass, or the scanner couldn't fetch or accept the plugin. The status can therefore point to a problem getting hold of the plugin as well as a problem found in it.

You don't have to guess which one applies. Open the plugin from **Submissions** at claude.ai/directory/manage, and the plugin's page names what to change. The next move is yours: push a fix and resubmit.